When a Poptin campaign already contains edited HTML and a template is to be attached, the aim is to avoid throwing those edits away. The Claude marketplace plugin Email Campaigns - Automations.app has a skill described with that condition: it locates a gallery template or a saved email template, previews it, and attaches it to the campaign while the edited HTML is kept. That skill is `apply-poptin-email-template`.